Three messages give Claude what it needs to finish after a tool in the developer's application has run: the user's first question, Claude's own tool-calling reply added as `{"role": "assistant", "content": response.content}`, and a user message with the `tool_result`. Sending them through `client.messages.create` in Anthropic's Python SDK, with `tools` and `tool_choice` unchanged from the first call, is the follow-up request. If its response is stored as `followup`, this line extracts Claude's answer:

```python
answer = next(block for block in followup.content if block.type == "text").text
```